To stop maintaining browser servers, a bike-parts price tracker signs up with a hosted browser service. The developer lists the safeguards she had and tries to mark which ones still work.

The browser toolset is in beta in the Claude Python and TypeScript SDKs. A browser in another container, one reached at a DevTools URL, and one from a hosted service are all remote browsers. With any of them, the URL policy (the check on `navigate`), request interception and the `confirm` approval callback still run in her own process.

A hosted browser removes one item from the list. The provider controls egress (outbound connections) and host isolation, and her egress policy doesn't apply there. The driver's request hook becomes her only check on the browser's requests, and she needs to find out what the browser's network can reach.